**Q: Longest reply Claude Opus 4.8 can write?**

128K tokens. Anthropic's changelog for Claude Opus 4.8 (model ID `claude-opus-4-8`) states that output runs to 128K tokens, where output means the tokens the model generates.

This figure is different from the context window, which Anthropic lists as its own number: 1M tokens by default on the Claude API, Amazon Bedrock and Google Cloud, and 200K on Microsoft Foundry. Running Opus 4.8 with the 1M window does not mean it writes a million-token response, because output tops out at 128K tokens. Output tokens on Opus 4.8 are priced at $25 per million.